Aiko types `ultrathink` at the start of a new Claude Code turn in her terminal, and the word stays plain. Her colleague's shows in rainbow colors, the sign that the keyword can raise that turn to `xhigh` effort (terminal support requires v2.1.311 or later).

She can try one of these fixes:

- Retype the word outside anything such as quotes, brackets, a path, or a command, in a prompt that doesn't start with `/`.
- Run `/model` and switch to Opus 5.5 or later, Sonnet 5.5 or later, Haiku 5.5, or Fable 5.1 or later.
- Unset the `CLAUDE_CODE_EFFORT_LEVEL` environment variable if it's set below `xhigh`.
- Raise her own `maxEffortLevel` cap to `xhigh` or above.
- Ask an organization admin to raise the organization's effort limit, if one applies.